**The event stream as the source of tool calls**

The event stream is where a client finds tool calls in a Claude Managed Agents (beta) session with async tools, the mode in which the agent works while its calls run. The client keeps the stream open and reacts to the event of each individual call. Waiting for `session.status_idle` is unreliable here: as long as other work goes on, the session remains `running`, and neither an idle event nor a webhook for the call is guaranteed to arrive.